**Getting the text after the frontmatter**

A bash script that wants the prompts or notes in a Claude Code plugin's `.claude/plugin-name.local.md` file, and not its YAML configuration, needs the content that follows the second `---` marker. This line captures it in the variable `BODY`:

```bash
BODY=$(awk '/^---$/{i++; next} i>=2' "$FILE")
```

The technique comes from the plugin-dev toolkit published by Anthropic, where the `plugin-settings` skill lists it under "Read Markdown Body".